**Troubleshooting: A Claude Team Plan Charge Isn't What We Expected**

These entries cover Claude Team plans purchased directly on the web.

**The invoice total is higher than the Projected total.**
The Projected total in Organization settings > Billing leaves out tax. The invoice includes it, calculated from your organization's billing address, so the invoice comes out higher.

**The payment method was charged less than the invoice total.**
Compare the charge with "Amount due" rather than with the total. Amount due is the total after subtracting any applied balance, which is credit already held on your account, and it is the figure your payment method actually paid.

**An invoice arrived in the middle of the billing cycle.**
An owner added members or upgraded seats. Anthropic invoices such changes at once and doesn't hold them for the next renewal invoice. The amount is prorated to the rest of the cycle, which explains why it is smaller than the full seat price.

**Two receipts arrived in one month.**
Check whether your organization has usage credits enabled. Seats and usage credits are billed separately, so one receipt is for the subscription and the other for credits. Nobody needs to have bought them by hand: a purchase made by auto-reload gets a receipt, just as an owner's purchase of credits or a usage bundle does.

**We removed members, but the bill stayed the same.**
Taking a member off the plan frees the seat for reassignment. It brings no credit and no reduction, because the charge follows the seats on the plan when a cycle starts. An owner must lower the total seat allocation ahead of renewal for the next invoice to drop.